Midway through preparing a new MacBook for a hiking-trail report agent with saved notes, a developer inspects a system file and gets `No such file or directory`. She assumes something is broken.

Nothing is. Memory stores in Claude Managed Agents (beta) need `/mnt/memory` on a self-hosted macOS host, and `/mnt` comes from a line in `/etc/synthetic.conf`. The inspection command is `cat -et /etc/synthetic.conf`, which marks line ends with `$`. A missing file or empty output means she can add the line, once, and the command creates the file when it is absent:

```bash
printf 'mnt\tSystem/Volumes/Data/mnt\n' | sudo tee -a /etc/synthetic.conf
```

Had the file existed with a last line lacking `$`, she would end that line first:

```bash
echo | sudo tee -a /etc/synthetic.conf
```

No line should be added if one starting with `mnt` is already there.